Etgar Bonar, CMO at the localization platform Lokalise, linked faster market entry to customer trust in AI translation. In the Lokalise case study on claude.com he explained, “Our customers can now enter new markets faster using AI translations because they trust that with proper context provided to our AI engine, they’ll see human-like quality for at least 80% of their translations.”